Operating a Spark/Delta lakehouse in natural language from Claude Code is the purpose of a 37-skill agent that Oracle offers in the Claude plugin marketplace. The lakehouse in question belongs to Oracle AI Data Platform (AIDP) Workbench, and the listing says the agent operates all of it. Oracle is named as the maker, and the plugin's name is the Oracle AI Data Platform Workbench Engineer Agent.